**Which federation scope replaces a workspace API key?**

*We're migrating a service from a workspace API key to Workload Identity Federation. It uses Messages, Files, Skills, and Managed Agents, and I want the same access afterward.*

Set the federation rule's `oauth_scope` to `workspace:developer`. A token minted under that scope has the access that a workspace API key in the same workspace has, meaning every non-administrative Claude API endpoint in the rule's workspace:

- Messages, with streaming and token counting
- Models
- Managed Agents and their sessions
- Files
- Skills

All four features your service relies on are in that list. Administrative endpoints fall outside the scope, and a request outside a token's scope returns HTTP 403.